Consider a service that called the Claude API on September 15, 2025 with a given endpoint, set of headers, environment variables, and SDK. The next day the same service kept working with nothing edited, although the console, docs, and help center had new names and URLs. What happened on September 16, 2025 was the unification of Anthropic's developer offerings under the Claude brand, which left developer interfaces as they were.